An amateur hockey league platform turns box scores into game recaps. One league has approved paying for its recaps through its own Claude organization, and the Python developer needs to change the existing call so that the charge lands there.

Linked billing, in beta on the Claude API, handles this through `client.beta.messages.create` in the Anthropic Python SDK. Keep `model`, `max_tokens` and `messages`, and add three arguments: `betas` for the beta header, `user_profile_id` for the profile that holds the league's connection, and `billing_policy` to name the payer. The client runs as your operator service account.

```python
import anthropic

client = anthropic.Anthropic()

message = client.beta.messages.create(
    model="claude-opus-5-6",
    max_tokens=1024,
    messages=[{"role": "user", "content": "Recap: Otters 4, Pines 2."}],
    betas=["user-profiles-billing-2026-10-01"],
    user_profile_id="uprof_01HV9Z",
    billing_policy={"type": "billing_policy", "bill_to": "user_profile"},
)

for block in message.content:
    if block.type == "text":
        print(block.text)
```

Trial runs aren't free. A test customer, meaning a second organization of your own, pays real money for these requests just as the league would.